**Console value for `relaunchEnforcementHours` not applied on proxy devices**

*I set `relaunchEnforcementHours` in the Enterprise Admin Console. Claude Desktop machines whose managed profile has nothing but proxy keys use 24 hours anyway. Bug?*

That is expected behavior. When a Claude Desktop device's managed profile (a macOS configuration profile, Windows registry policy, or Linux managed settings file) contains only the network proxy keys, the device ignores the console's `relaunchEnforcementHours` and uses the default of 24 hours. The proxy keys have to stay in the profile because the console can't set them. To get a different value, either set both `relaunchEnforcementHours` and `configRecheckIntervalMinutes` in the profile, or add `forceLoginOrgUUID` to the profile so both keys stay in the console. The second option also limits sign-in on the device to your organization.